A knowledge base whose authoritative copy lives in another CMS (content management system), content structured in a way that web sync alone cannot cover, or a requirement for ingestion and updates that are automated and repeatable: each of these points to the same flow in the partner-built Zoom plugin for Claude. In the anthropics/knowledge-work-plugins repository, that flow is called the Virtual Agent Knowledge Base Sync Pipeline, and it keeps outside content synchronized for Zoom Virtual Agent responses.